**A notification can try to redirect a desktop agent**

Text that pops up on a desktop may be an attempt to steer the agent: to make it type in an unintended window, or set off something with real consequences. The risk exists because a model like `claude-opus-5-6` is guided by what is displayed when picking its next step. For that reason, clipboard text, window titles and anything else visible must not be run or passed along unchecked. This handling is a safety step for every driver and deployment built on the beta computer toolset in Anthropic's Python and TypeScript SDKs.